When a contract sent from Claude turns out to be missing from storage, a developer's MCP server tries to recover by handing Claude a fresh link. Its error messages also include the old link and state string to help with debugging.

Both habits break the rules of Claude's file transfers, which use the experimental extension `io.modelcontextprotocol/files`. An upload has two tool calls. The first is answered with an upload request, which holds the upload URL and `requestState`, the string that Claude sends back. The second call must never be answered with another upload request. If the file didn't arrive, the server returns a result with `isError: true` and doesn't run the tool.

The upload URL and `requestState` are treated as secrets and kept out of results and errors, so the developer strips them from every message. The extension may have breaking changes.